**Stagehand: environment variables for remote sessions**

The Stagehand plugin for Claude Code supports remote browser sessions via Browserbase in addition to local Chrome. To enable the remote sessions, the user sets two environment variables:

```
BROWSERBASE_API_KEY
BROWSERBASE_PROJECT_ID
```

Stagehand's listing in the Claude marketplace gives setting both variables as the step that turns remote sessions on.